The Capabilities tab of a custom role on a Claude Enterprise account shows the permissions for Claude Code cloud sessions and Remote Control. An admin sets these permissions by editing the custom role in admin settings. Anthropic's claude.com changelog entry on the feature illustrates this with a custom role whose Capabilities tab has both Claude Code cloud sessions and remote control switched on.